**Q: A colleague mentioned a portfolio-rebalance-review skill from Anthropic. Where does it come from, and what does it do?**

It belongs to Claude for Financial Advisors, an Anthropic plugin of ready-to-run workflows for Claude Cowork. The workflows draw live data from the tools a firm already uses, by way of third-party connectors. The portfolio-rebalance-review skill reviews a client or household portfolio end to end in a fixed order: performance, drift, analytics, model mapping, rebalance prep and finally a rebalance rationale memo. It adds a current-against-proposed comparison when the advisor asks for one. The plugin is a reference implementation that is not actively maintained or monitored, and it is provided AS IS, without warranty.